A legal-research startup runs long agent jobs and has a cron script that asks the API every minute whether each job has changed state. Most of those calls return nothing new, and the team wants to be told when something important occurs.

Webhooks in Claude Managed Agents (beta) fit this need. A session in Managed Agents is a long-running interaction, and webhooks notify your server of major state changes without polling. The team registers an endpoint and subscribes it to the events it cares about, such as `session.status_idled` or `session.status_terminated`, then retires the cron script.

Webhooks do not replace the session's SSE event stream. Most real-time interaction still happens over that stream, so the live view that researchers watch should keep using it. Webhooks cover the major events alongside it.